Two sister companies are each replacing staff laptops and copying Claude Desktop on third-party (3P) data over. A copy needs the same organization on the old and new device, and each company meets that differently.

Sam's company uses MDM, and its profile only points to a bootstrap server, which still counts as MDM. Sam puts the managed configuration on the new laptop before Claude Desktop launches. He also checks that both devices' managed configurations set the same `deploymentOrganizationUuid`, or that neither sets it.

Adaeze's company uses the Enterprise Admin Console, so she has no managed configuration to deploy. When the app asks the employee to sign in to Claude, the employee uses the same account and organization as on the old laptop.